**Q: My self-hosted Managed Agents worker claims a work item, and there's a `secret` field on it. What is that for?**

That field holds a credential that Anthropic issues for one particular session. In Claude Managed Agents (beta), a work item is what gets claimed from a self-hosted environment's queue, and a worker is the process that runs the session's tool calls. Each claimed item can carry a `secret`, spelled `Secret` in C# and Go. When the item has one, the worker running that session uses it to authenticate. The secret has a second job too: the worker needs it in order to mount memory stores. Note the word "can": the authentication rule applies when the work item does carry a secret.